**Q: My understanding is that the thing that makes AI agents efficient, not waiting for a person to sign off on every step, is also what makes a hijacked one dangerous. Is that right?**

Yes, that is the point Anthropic's Zero Trust for AI agents guide makes. Agents execute operations without human initiation or approval at each step. The guide's example is an agent researching a topic, which might search the web, synthesize information and produce a report without human review. In the guide's words, "This efficiency also means a manipulated agent can cause harm at machine speed."